A theater-program layout assistant finishes a season-long pilot with an opera house that paid for Claude usage from its own Claude organization. The developer wants to sever the payment tie, and also wonders how he would learn if another venue severed it first.

The tie is a Linked billing connection (beta, part of Claude Platform OAuth), which binds a customer's Claude organization to the user profile representing that customer. From the developer's side there are two usual exits: an Admin of his organization unlinks the opera house in the Claude Console, or his back end ends the connection through the API. The Console suits this one-off, and the API suits automation. Some less common endings exist too.

A venue can also unlink the app itself, and Anthropic doesn't notify the developer. He should check whether customers are still linked, since the Claude API refuses customer-billed requests once a connection ends.